**Step 6 of the sandbox move on GKE patches pods and PVCs fine, but every Secret patch is denied by a policy. Can I skip those?**

Yes, but it leaves you a manual chore. In self-hosted Claude Managed Agents, step 6 of the move to the Agent Sandbox `v1beta1` API updates owner references. When an admission policy rejects the Secret edits, run the loop without `secrets,` in each environment's namespace:

```bash
for object in $(kubectl -n cma get pvc,pods,services -o jsonpath='{range .items[?(@.metadata.ownerReferences[0].apiVersion=="agents.x-k8s.io/v1alpha1")]}{.kind}/{.metadata.name} {end}'); do
  kubectl -n cma patch "$object" --type=json -p '[{"op":"replace","path":"/metadata/ownerReferences/0/apiVersion","value":"agents.x-k8s.io/v1beta1"}]'
done
```

From then on, each time a sandbox that predates the move is deleted, delete the Secrets with names beginning `<sandbox-name>-nonce` yourself. If they stay, that sandbox's session can't get a new sandbox.